**Q: Where in a customer-held Cloud Storage bucket does Anthropic look for responses to Safety Cases?**

Anthropic reads them from `review-responses/`. In a Google Cloud Storage bucket that your customer holds with Enterprise Frontier Safeguards (EFS) on Claude Platform, that folder sits under `<organization ID>/<user profile ID>/`. It isn't under `<organization ID>/` alone, which is the layout that other EFS pages show.

The longer prefix also applies to `safeguards-data/slab/` and to the access that the customer grants their reviewers. Tell your customer about the user profile segment when you send them the Terraform file and commands, so that they use it for all three.